**Q: We set `chatSessionRetentionDays` and never touched `desktopHome`. My understanding is that this keeps Claude Desktop on its current view and covers deletion of new conversations. Still right?**

No, Claude Desktop v4.16336.0 (2026-11-03) made a breaking change here. For launches after 12:00 PM PT on November 10, 2026, it had an unset `desktopHome` read as `standard`, the value under which Unified Claude opens with Cowork on, even in deployments that set `chatSessionRetentionDays`.

Deletion needs attention too. A new conversation that is a Cowork task follows `coworkSessionRetentionDays`, and the chat period does not apply to it. Set both `chatSessionRetentionDays` and `coworkSessionRetentionDays`. If the two values differ, administrators are shown a configuration warning.